**Q: E-signatures and separate signed copies: handled in the `/written-consent` template?**

Both are. The consent template in the corporate-legal `/written-consent` skill, from Anthropic's claude-for-legal repository, closes with a clause allowing execution in one or more counterparts (separately signed copies), each deemed an original and all together constituting one and the same instrument. The clause adds: "Electronic signatures shall be deemed original signatures for all purposes." After it comes one signature block per required director or committee member:

```
_______________________________
[Director Name]
[Title, if applicable]
Date: _______________
```

Separately, the skill has Claude research which signature forms are valid in the company's state of incorporation.